**Should I show Claude's mid-loop reasoning in my UI so people know the agent is still working?**

If all you want is a status line between tool calls, with no reasoning on screen, use progress updates. That Claude Platform feature is the one meant for telling users what is happening between calls.

Interleaved thinking serves a different purpose. It is the thinking that Claude does after a tool returns, before it makes the next call or answers, and it helps an agent adapt its plan to the results. On the Messages API you read it by setting `display` to `"summarized"` in the `thinking` parameter and reading the thinking blocks in each response. Putting those blocks in your interface means showing reasoning, which is more than a status line.